**`CLIConnectionError: Failed to start Claude Code` (Claude Agent SDK, Python)**

`Failed to start Claude Code: <detail>` is the message that the Python Claude Agent SDK attaches to a `CLIConnectionError` when a file exists at the resolved Claude Code CLI path but cannot be launched. The `<detail>` part is the operating system's own error, passed along from the failed launch.

```
Failed to start Claude Code: <detail>
```

The TypeScript Claude Agent SDK reports the same kind of failure differently. It rejects the message iteration, and the error it rejects with carries no SDK class.